# Troubleshooting: an MCP SEP is stuck or was closed

These entries cover Specification Enhancement Proposals (SEPs) in the Model Context Protocol (MCP) project and the working groups, run by Leads, that handle them.

**Symptom: the SEP pull request is written, but you are unsure it can be marked ready for review.**
Check two conditions. The proposal must have been discussed beforehand with the relevant working group, and that group must have agreed to sponsor it. If either is missing, take the proposal to the group before marking the pull request ready.

**Symptom: you assume you cannot approach the working group because you are not a member.**
Membership is not a requirement for taking part in a group's work. You can also contribute to several groups at once, limited only by your time.

**Symptom: a working group Lead closed your SEP.**
Leads triage the SEPs within their group's scope and close the ones that do not fit the roadmap. The Lead has to give a written rationale on the pull request, so read that first. If you disagree, you may appeal to the Core Maintainers as the author.

**Symptom: a Lead is sponsoring your SEP and you expected that to make it part of the specification.**
Sponsorship and approval are separate things. A working group Lead may sponsor SEPs that fall inside the group's scope, but a Lead's authority extends to the group's operations and does not include approving the specification.